**How do I replay one person's Office agents session from our collector? We sign in through Claude.ai.**

On a Claude.ai deployment with a custom OpenTelemetry collector:

1. Filter spans by `user.email` (or `user.account_uuid`) and `session.id`.
2. Sort the `agent.query` spans by start timestamp. Each one is a user turn.
3. Read `user.message` for the prompt and `document.url` for the file being worked on.
4. Order that turn's child `agent.tool_execution` spans by timestamp to see the actions taken. `tool.input` shows what was attempted, `tool.output` the result, and `tool.accept_decision` whether the user explicitly approved.

Assistant response text isn't included in the spans, and prompts, tool inputs and tool outputs hold the first 4000 characters. Direct-provider deployments carry no `user.email` or `user.account_uuid`, so step 1 differs there.